**Index position does not reveal the speaker in an Inference hooks transcript**

Treating even positions as the user and odd positions as Claude breaks in Claude Enterprise Inference hooks requests. A turn disappears completely when all of its blocks are excluded, so user and assistant entries need not alternate. A user-side entry may also hold tool output, since tool results are filed there just as in the public Messages API. The AI security server should read each entry's `role` field, `user` or `assistant`, in the `messages` array.